# Decision guide: what a remote session transcript can answer

Use these questions before and after calling the Compliance API endpoint `GET /v1/compliance/apps/sessions/remote/{claude_remote_session_id}/messages` with a `cse_...` identifier.

**Is this the right endpoint for the content?** Choose it for one session's user prompts, assistant responses, tool calls and tool results. It will not supply thinking blocks or images.

**What does the error status call for?**

| Status | Cause | Response |
|---|---|---|
| 400 | The session identifier is malformed. | Correct the identifier. |
| 404 | The session is `pending`, deleted, or outside the organizations the key may read. | Work out which of the three applies. |
| 403 with `organization_compliance_restricted` as the `error_code` in `error.details` | Compliance settings of the session's organization, or of the key's own, disallow reading remote sessions through this API. | Stop retrying until the settings change. |

**Did the user type this text?** The `added_as_context` field on a `text` block cannot confirm it. True, with empty `text`, means the server matched the exact wording of a note that a Claude app adds for the assistant and withheld it, which does not prove an app was the author. False also covers added text that is exported in full. Assistant messages always show false.

**Is this text complete?** When `truncated` is true, something is missing. The text passed the server maximum of approximately 1 MiB, or it is Claude Code's placeholder for content too large to store. On sessions returned as the user's chat, part of the message may have been left out, such as files, pre-edit words or app-added wording. When `truncated` is false, the assistant may still have received more than the block shows.